# How Enterprise Admin Console settings reach Claude Code in the terminal

An administrator manages an organization's settings in the Enterprise Admin Console, and Claude Code in the terminal follows many of them. The fields that it follows sit under **Organization settings > Desktop 3P**, on six pages: **Connection**, **Capabilities**, **Connectors**, **Plugins**, **Telemetry & updates**, and **Appearance**. The first two pages decide where model requests go, which models a developer can choose, and which permission modes are available.

## Where requests go

The **Inference provider** field on the **Connection** page, together with the fields for the chosen provider, tells Claude Code to send model requests to that provider or gateway. Two providers are exceptions to this rule: Claude Platform on AWS and Claude Models on Google Cloud (Anthropic managed).

## Which models appear

The **Model list**, also on the **Connection** page, supplies the entries that `/model` shows in Claude Code. A developer can pick only a model that is on the list. Each entry can carry two further fields:

- **Tier alias** makes Claude Code use that model for the tier, as when a developer runs it with `--model haiku`.
- **Max effort** sets a ceiling, and developers can't raise that model's effort above it.

## Which permission modes are available

Two switches on the **Capabilities** page restrict the permission modes. **Disable bypass permissions mode** makes Claude Code refuse bypass permissions mode. **Allow Auto mode** works in the other direction: Auto mode becomes unavailable to developers when the switch is off. An administrator who wants to remove both modes therefore sets **Disable bypass permissions mode** and turns **Allow Auto mode** off.